An administrator hoping to limit Claude's SharePoint search to a few chosen sites through `*.Selected` permissions cannot do so: the search underneath runs across the whole tenant, so site-specific permissioning is unsupported in the Microsoft 365 connector. Searching with a work or school account relies on `Files.Read.All` and `Sites.Read.All` instead, and users still see only data they already have permission for. Finding documents and pages is the job of `sharepoint_search`, while looking up a folder by its name is done by `sharepoint_folder_search`.